# How marketplace updates reach devices in Claude Desktop on 3P

An organization hosts its plugin marketplace either in a git repository or over HTTPS as a `url` marketplace. Either kind can be pinned, meaning that the configuration fixes the exact version devices get: `ref` set to a full commit SHA for git, or `manifestSha256` for a `url` marketplace. The hosting type determines how a release is published, and the pin determines when it arrives.

Publishing to a git marketplace means pushing to the branch or moving the tag. A pinned entry needs one more step, which is to put the new commit SHA in `ref` and deploy the configuration.

A `url` marketplace is updated by publishing the new archive and then changing that archive's `url` and `sha256` in `marketplace.json`. For a pinned entry, the administrator also updates `manifestSha256` and deploys the configuration. From Claude Desktop 19.39161.0 on, a user whose `manifestSha256` doesn't match the file can't add plugins from the marketplace.

A pinned marketplace syncs when the new pin reaches the device. An unpinned one syncs at launch, about every 10 minutes, and whenever a user opens a new session, **Plugins** or **Settings**. Unpinned entries whose `credentialKind` is `userGit` or `credentialHelper` are throttled: opening or returning to a new session, or opening Plugins or Settings, triggers a check at most once every five minutes. A newly published skill can therefore be absent from the `/` list until the user sends the first message.

An update can also overwrite local files. It may replace the on-device folder of every plugin in the marketplace, which discards edits that users made there along with files that a plugin wrote to its own folder. Plugins should keep their data in another place, such as the user's home folder.